# Timeline: One Morning of a Price-Comparison Session

The log below follows a single Claude Managed Agents session (beta, header `managed-agents-2026-04-01`) whose agent compares supplier prices on the web. The times are illustrative.

**09:00, `idle`.** The session is created without `initial_events`, so it starts in `idle` and waits for a user message.

**09:01, `running`.** A message arrives and the agent begins executing.

**09:12, `rescheduling`.** A transient error occurs. The session retries automatically. An unrecoverable error at this point would have ended it as `terminated` instead.

**09:20, `idle`.** The agent pauses for a tool confirmation. Waiting for a confirmation and waiting for a message share this one status.

**09:45, `idle`, update rejected.** The operator notices results from an irrelevant marketplace and tries to add it to `blocked_domains`, one of the domain filters among the per-tool web settings in `agent.tools`. The request returns a 400 error. A workflow run opened earlier is paused, and a paused run counts as open just as a running one does. An agent update needs both an `idle` session and no open run.

**10:30, `idle`, update accepted.** Every run has ended, so the same change succeeds. The new `blocked_domains` list applies for the rest of this session. An edit to `allowed_domains` would follow the same rules.

**10:31.** The operator inspects the underlying agent and finds its filters unchanged, because the update belonged to this session alone.